Every time Aisha adds a Claude feature to her recipe-publishing site, she designs the multi-step logic from nothing. A coworker mentions the evaluator-optimizer, and she spends an hour looking for a setting that turns it on.

The evaluator-optimizer is a workflow pattern, a repeatable recipe for implementing features with Claude. In it, a Producer creates output, a Grader evaluates the output against criteria, and feedback cycles back until the Grader accepts. The pattern has worked well for other engineers, and starting from proven patterns like it can save significant time and help a developer avoid common pitfalls that others have already solved. Workflows don't implement themselves, though. Aisha still has to write the actual code: the call that drafts a recipe introduction, the call that grades it and the loop that passes feedback between them.